**Reference: five ways to inspect memory and instruction files in Claude Code**

Claude Code carries knowledge between sessions through instruction files that you write (`CLAUDE.md`, `AGENTS.md`, rules files) and through auto memory, the notes that Claude writes for itself. Each question about them has its own check.

**"Was my `AGENTS.md` read?"** Run `/memory`, and look for the file's path in the list. This works from v2.1.280. Earlier versions left a directly read `AGENTS.md` out of both `/memory` and `/context`, and the check there is to ask Claude what its project instructions say.

**"What has auto memory saved?"** Run `/memory` as well. When the **Open auto-memory folder** option is shown, selecting it lets you read, edit, or delete the markdown files.

**"Is a startup file too large?"** Run `/status` in the terminal. It warns about a CLAUDE.md, rules file, or `@path` import that loads at session start and is too big. The warning begins at 40,000 characters per file with a 200K context window, and a warning also appears when smaller files together pass a combined limit.

**"What can I cut?"** The `/doctor` checkup proposes trims for a checked-in CLAUDE.md. It removes what Claude can derive from the codebase (directory layouts, dependency lists, architecture overviews) and retains pitfalls, rationale, and conventions that differ from tool defaults.

**"How many characters does an on-demand file have?"** In Bash or Zsh:

```bash
wc -m path/to/CLAUDE.md
```

Files that load on demand, such as a subdirectory's `CLAUDE.md`, have a per-file size limit. If the count exceeds it, trim the file or move part of it into rules files, which are each measured separately.